Couriers for a grocery-delivery service message a dispatch assistant from their phones. Long ago a developer wrapped every Claude API call in a loop that resends the request after a timeout. The team now wants later turns to upload only the courier's newest message.

That calls for a message thread, where each call after a conversation's first sends only its new messages. The resend loop is a problem, though. A thread clashes with techniques that send one call twice. A client retry is one. A hedged request, where a duplicate is sent in case the first is slow, is another.

The team should take stock of every latency technique in play, including old wrappers like this one, and check each against the field rules and unsupported features in the Message Threads documentation before adopting `thread`. Retries also count in any later timing.